**Zoom AI Services Scribe: suitable jobs**

Zoom AI Services Scribe fits three kinds of work, according to the Scribe Transcription Pipeline use case in the partner-built Zoom plugin for Claude. The first is one uploaded file that should be transcribed immediately. The second is transcription of an S3 archive in the background. The third is post-processing exported media files into searchable transcript data. The plugin's `scribe` skill is the one to use for each of them.